Austin Ray, Senior Software Engineer at the financial operations company Ramp, described working with Anthropic this way: "Our partnership with the Anthropic team has been exceptional." In Anthropic's customer story, he said Ramp had direct communication channels where its engineers could flag issues as they arose and that responses had consistently been swift and effective. That support, he said, built trust and made it easier to expand Ramp's use of Claude Code.